Priya writes grant proposals during the day and maintains a small open-source library at night. She wants one AI service for both jobs and assumes she would have to pay for a chat assistant and a coding assistant separately.

An individual Claude Pro, Max, or Ultra subscription covers both needs. It includes Claude on the web, desktop, and mobile apps, which suits her writing, research, and analysis. It also includes Claude Code, a coding tool that brings Claude models directly into the terminal or a supported IDE. With Claude Code she can hand off complex coding tasks while keeping transparency and control over what happens. She drafts proposals in the Claude app and uses Claude Code for her terminal-based library work, all under one subscription.

This arrangement describes individual consumer plans. Members of a Team or Enterprise organization follow separate guidance for Claude Code.